**Q: Doesn't every defamation plaintiff have to show actual malice? I expected the litigation-legal plugin's template to say so.**

It doesn't. The defamation (libel / slander) template in the claim-chart skill of Anthropic's litigation-legal plugin splits the fault element in two. A private plaintiff on a matter of public concern shows negligence. A public figure or public official shows actual malice under *New York Times Co. v. Sullivan*, 376 U.S. 254 (1964).

Fault is the third of four baseline elements, taken from Restatement (Second) of Torts § 558 and the CACI 1700 series of California pattern jury instructions. The others are a false statement of fact (not opinion), publication to a third party, and damages, where per se categories may obviate special damages. Your jurisdiction's own elements control.